**Tracing a question from start to finish**

A junior developer inherits a travel agency's chat app, in which Claude answers questions about bookings held in an outside reservation service. A customer asks about a flight, the answer comes back without the booking data, and he cannot tell where to start looking.

The app uses the Model Context Protocol (MCP), a protocol for connecting Claude to external services and data sources, so the MCP request-response flow gives him a map. A user query passes through an MCP client to external services, and the result goes back to Claude.

He checks the stages in that order: the customer's query, the MCP client, the reservation service, and the return of the result to Claude. To examine the MCP server's functionality, he can open the built-in MCP Server Inspector, a browser-based interface for testing and debugging.